Luis wants the logs of his construction firm's proxy to show which company and which Slack channel's Claude made each call. He was about to ask for a custom header to be added.

The identity token that Claude Tag sends to a gateway, the service you run between Claude and your internal systems, already has this. Its `sub` claim names exactly one agent in one organization, an agent being Claude's identity in one Slack channel. For your organization's agents it begins with the **Subject prefix**:

```
wimse://identity.anthropic.com/org/<your organization ID>/agent/
```

Luis can copy his prefix from the **Connect a gateway** dialog. The organization ID, the part between `/org/` and `/agent/`, also appears on its own in every token as the `tenant` claim, so he can read it without splitting the subject.